On the second of the month, a controller pulls last month's Claude costs through the Claude Enterprise Analytics API and files them. A few days later the same query returns slightly different totals, and she suspects a bug.

This is expected behavior. Cost and usage data typically lands within about four hours, occasionally up to 24, and it can be revised until seven days after the end of the month it belongs to. For final totals, she should wait until that seven-day window closes before querying the month. March figures, for example, are final once seven days have passed after March 31.

Engagement endpoints run on a different schedule. Users, skills, plugins and connectors update daily with roughly a one-day lag, so today's activity won't appear there until about tomorrow.